Experience with claude.ai does not always predict how context behaves in an application built on the Claude API. Standard API requests carry earlier turns in full, so the window fills turn by turn. A chat interface like claude.ai has another option available: it can manage the window on a rolling basis, known as "first in, first out".